# Preparing a Mac so a project can test an iOS app

Before Claude can test an iOS app from Projects in Claude Code Desktop, it must be able to work on your Mac and to edit files and run commands in the app's folder. Both are configured in Claude Desktop (v19.28495.0 or later) at **Settings > Code**. For the first, choose **Continue and start new sessions** or **Only start new sessions** in the Remote Control dropdown. For the second, put the app's folder in the **Folders** list. Team and Enterprise users also need Remote Control on for their organization. The iOS Simulator pane that shows the test is a macOS public beta.